The Catalyst by Zoho plugin, according to its Claude marketplace listing, makes several kinds of development work easier. The listing names creating backends, managing databases and storage, deploying applications, automating tasks, and integrating with Zoho and external services. It adds that developers can do this work without switching between multiple tools.